An application that sends people into Zoom meetings may want to know which of its users joined, and to recognize the same person from one session to the next, for analytics and tracking. The mechanism for this in the Zoom Meeting SDK for Web is the tracking ID, as documented by the partner-built Zoom plugin for Claude in Anthropic's knowledge-work-plugins repository on GitHub.